**What `ccr_session_tags_updated` contains**

`ccr_session_tags_updated` appears in the Claude Compliance API Activity Feed (Claude Enterprise) when tags on a remote session change. Read it to follow those changes, since polling by `updated_at` can miss them. It lists the IDs of the changed tag keys and never a key's text or a value. Moving a session into or out of a project doesn't record it, and a session that continues a chat records `claude_chat_tags_updated` instead.